A model's built-in treatment of earlier thinking, such as keeping all of it on Claude Haiku 5.5 and later or on all Fable and Mythos models, applies under one condition: the Claude API request contains no thinking clearing strategy. Once the strategy is listed without a `keep` value, every model gets `{type: "thinking_turns", value: 1}`, which retains thinking blocks for one assistant turn. The strategy in question is `clear_thinking_20251015`, part of the context editing beta enabled by `context-management-2025-06-27`, and `{"type": "clear_thinking_20251015"}` alone is enough to replace the per-model default.